The client project has wrapped up, and Tomás, who runs operations at a small design agency, wants to retire the area his team used for it on the Claude platform. He would like to do it from his end-of-project script.

In the Claude platform Workspaces API, the operation he needs is Archive Workspace. It is a POST request to the workspace's own path with `/archive` added at the end:

```
POST /v1/organizations/workspaces/{workspace_id}/archive
```

Tomás replaces `{workspace_id}` with the ID of the workspace for the finished project. The suffix matters. A POST to `/v1/organizations/workspaces/{workspace_id}` without `/archive` is Update Workspace, a different operation. If he needs to see the organization's workspaces before choosing one, List Workspaces is available at GET `/v1/organizations/workspaces`.